Which of the features released for Claude Opus 4.7 on April 16, 2026 called for a beta header? Sending images of up to 2,576 pixels on the long edge did not, because high-resolution support was automatic. Selecting the `xhigh` effort level did not either. Giving the model an advisory token budget for a whole agentic loop did: that beta feature, task budgets, required `task-budgets-2026-03-13` in the request.